Maya leads a three-person product design team at a furniture retailer. Her week is split between giving feedback on mockups, tidying the component library, rewording error messages and preparing specs for engineers, and she wants one Claude add-on that covers this spread of work.

The Design plugin in Anthropic's knowledge-work-plugins GitHub repository fits that need. It is a design productivity plugin that helps with six areas: design critique, design system management, UX writing, accessibility, research synthesis and developer handoff. The plugin is primarily designed for Cowork, Anthropic's agentic desktop application, so that is the natural place for Maya to use it. A teammate who prefers Claude Code is not shut out, because the plugin also works there.